Trading signals that were researched, backtested and proposed by AI had reached production at Man Group, where they were running real capital. That claim opens the description of a Code with Claude session held in London, which states that such signals were in production "right now." Tushara Fernando gave the talk, and its title is "Building signals that trade themselves."